An online auction house is retiring the agent that relists unsold lots, and the operator needs to know when its access to the listing tools truly ends. The agent runs on self-hosted Claude Managed Agents and authenticates to an MCP gateway with agent identity tokens, short-lived JWTs that the server signs for each tool listing or call.

There are two ways to stop the tokens: remove the MCP server entry from the agent, or archive the agent. Removing the entry suits an agent that still has other work, while archiving suits this retirement.

Neither step cancels a token that has already gone out. Such a token stays valid until the time in its `exp` claim, which by default is at most 5 minutes. Whoever holds it can act as the agent at its audience until then, so the operator counts that window into the shutdown plan.